Ten minutes before a meeting, Dara, a product manager at a logistics firm, had a diagram of a delivery flow that Claude had made for her. She wanted a link her colleagues could open in a browser, and she had a Railway account.

The Railway connector offers a route. According to its Claude marketplace listing, the connector lets Claude publish self-contained artifacts to a public URL "in seconds" via Railway Functions. The listing gives three examples of such artifacts: a static page, a React component and a diagram. Dara's diagram fits the third example, and the connector's tools include one named `deploy-artifact`. She asks Claude to publish the diagram through the Railway connector and then shares the link. Two details matter for her: the artifact has to be self-contained, and the resulting URL is a public one.